**Three red runs after a config edit**

Operators at a solar installer tune an export job through a YAML file. After a round of edits, three runs fail with 400 `invalid_request_error` responses from the Claude Compliance API:

```text
limit: Input should be less than or equal to 1000
created_at.gte: Input should be a valid datetime or date, invalid character in year
activity_types[].0: Input is not one of the permitted values.
```

Each message begins with the parameter name, adds the element's position for an array, and ends with the constraint that failed. The first says that `limit` exceeds the maximum. That number belongs to this endpoint, since every list endpoint has its own range. The second appears when a `created_at.*` or `updated_at.*` value cannot be parsed, and an RFC 3339 value such as `2024-03-01T00:00:00Z` fixes it. The third points to position `0` of `activity_types[]`, which holds an unsupported activity type. Correcting the named setting and resending clears each failure.